Amazon stores and reviews the retained requests of an end customer who no longer has Enterprise Frontier Safeguards (EFS), the feature that otherwise keeps retained Claude prompts and responses in customer-controlled storage. A platform on Amazon Bedrock makes that change when the customer departs EFS or their approval is lost, and the order matters. Traffic should drop the project ID before the enrollment is switched off, because a disabled project can cause 400 errors for calls that name it. The closing step is `put-trusted-access-program-project-enrollment` with `--opt-in disabled`.